**Frequently asked questions: can my setup compare Claude effort levels?**

*What exactly is being compared?*
Effort, a Claude API setting that governs how many tokens Claude spends on a response. A request carries it as the `effort` key of `output_config`, for example `output_config={"effort": "medium"}` on `client.messages.create` in the Python SDK.

*We use a Sonnet model. Is this only for Opus?*
No. Four Sonnet models are supported: claude-sonnet-5-6, claude-sonnet-5-5, claude-sonnet-5 and claude-sonnet-4-6. The other families are:

- Haiku: claude-haiku-5-5
- Opus: claude-opus-5-6, claude-opus-5-5, claude-opus-5, claude-opus-4-8, claude-opus-4-7, claude-opus-4-6, claude-opus-4-5-20251101
- Fable: claude-fable-5-2, claude-fable-5-1, claude-fable-5
- Mythos: claude-mythos-5-2, claude-mythos-5-1, claude-mythos-5, claude-mythos-preview

*My model is on that list. Can I send all five levels?*
Not necessarily. The five levels are `low`, `medium`, `high`, `xhigh` and `max`, but only certain models offer the last two. Check which levels your model has, and leave the missing ones out of the comparison.

*Is this a beta feature?*
It is not. Its status is stable.

*We reach Claude through a cloud provider. Does that matter?*
The status is stable on each of these: Microsoft Foundry, Amazon Bedrock, Amazon Bedrock (bedrock-runtime), Claude Platform on AWS, Claude Models on Google Cloud (Anthropic managed), Claude Models on Google Cloud (Google managed), and the Claude API itself.

*Is it eligible for ZDR (zero data retention)?*
Yes, with one exception to keep in mind: restrictions apply to Covered Models.